**When quality is fine but responses are slow and expensive**

Some Claude Platform workloads already meet their quality bar with room to spare, while the bill and the wait are larger than the team would like. Switching models is not the only option. The team can keep its current Claude model and accept somewhat less intelligence in exchange for reduced cost and latency. The setting that makes this exchange is effort, and Anthropic's advice for the case of high costs with acceptable quality is to try a lower level on the model already in use.